In a design review for a fantasy-sports site, someone writes "Claude via AWS" on the whiteboard. The product has weekly player blurbs, sent as Messages API requests, and a draft-day assistant planned on Managed Agents. The on-call engineer asks whether she will be able to inspect slow or failed requests for both.

The answer turns on which AWS offering is meant. OpenTelemetry tracing, which records a request as a trace made of steps called spans, isn't the same across them. Claude Platform on AWS supports it for both the Messages API and Managed Agents, on all models. Amazon Bedrock and Amazon Bedrock (bedrock-runtime) list support for the Messages API only, also on all models. The blurbs can be traced on any of the three, while traced sessions for the draft-day assistant point to Claude Platform on AWS.